**My test asserts `response.diagnostics is None` and always passes. Does that prove my prompt prefix is stable?**

Only if the test really requested a comparison. With cache diagnostics on the Claude API, a `null` `diagnostics` field (`None` in the Python SDK) has three possible origins. One is the result you want: nothing diverged from the previous request before the last cache breakpoint. The other two carry no information about stability: the request didn't include the `diagnostics` object at all, or it passed `previous_message_id: null`, as a first turn does.

A test that forgets the parameter, or never updates the stored ID, therefore passes while comparing nothing. Make it also confirm that the checked request sent a real response `id` in `diagnostics.previous_message_id`.